An insurance-claims intake service shares one request builder across models. It always fills in a reasoning setting and always forces a call to a claim-recording tool. Pointed at Claude Opus 5.5, it receives only 400 errors.

Both habits are rejected by Claude Opus 5.5 (`claude-opus-5-5`), which launched on September 22, 2026. Thinking can't be disabled on this model, and both of these settings return a 400 error:

```
thinking: {"type": "disabled"}
thinking: {"type": "enabled", ...}
```

The `tool_choice` types `any` and `tool` also return a 400 error, as they do on Claude Fable 5.1.

Two edits to the builder resolve it. First, omit the `thinking` field entirely and control thinking depth with the effort parameter. Second, set the `tool_choice` type to `auto` and use strict tool use for the claim-recording tool.